Claude Fable 5.2 gave early testers good results as the planner and orchestrator for other models. In that role it hands work to subagents, and this delegation can speed up work that runs well in parallel. The tradeoff is cost, since subagents can make up a large part of what a session costs. Developers should therefore check which model their subagents run on by default.